**Q: I'm new to this. If I hook Claude up to our company's Google Drive, do I still have to upload each file by hand whenever I want it read?**

Not with an MCP connection. MCP, the Model Context Protocol, is an open standard for connecting AI assistants to external systems where data lives. Anthropic's guide "Skills explained" (March 5, 2026) uses exactly this case as its example: once Claude is connected to a company's Google Drive via MCP, it can search documents, read files and reference internal knowledge without manual uploads. According to the guide, the connection also persists and updates automatically.